A data engineer runs a Python batch job that tags product reviews for an online store. All of her AWS code uses Boto3, and she has heard that a new default API version can cause 400 errors for Claude models numbered 4.6 or lower on Amazon Bedrock. She wonders whether her job is exposed.

Claude on Bedrock is reachable in two ways: through Anthropic's client SDKs or directly through an AWS SDK such as Boto3. The default of API version `2026-10-21` belongs to the latest Anthropic SDK. When `InvokeModel` on the `bedrock-runtime` endpoint is called through an AWS SDK, the developer writes `anthropic_version` into the request body herself, so the Anthropic SDK's default has no effect on those requests. She can continue with Boto3, installed like this:

```bash
pip install "boto3>=1.28.59"
```